**`allowed_domains` and `blocked_domains` share one rule set**

`allowed_domains` names the only hosts that a web tool can reach, and `blocked_domains` names hosts that it cannot reach. On the `web_search` and `web_fetch` config entries of Claude Managed Agents (beta header `managed-agents-2026-04-01`), both obey identical rules:

- An entry sets at most one of the two lists.
- A list holds 1 to 64 domains.
- Each domain is 1 to 255 characters long.
- A domain appears only once in a list.

An entry with both lists produces `Only one of allowed_domains or blocked_domains may be set.`